`oidcIssuerProfile.issuerUrl` is the query that makes `az aks show` print an Azure Kubernetes Service (AKS) cluster's OIDC issuer URL. Setting up Entra Workload Identity for Claude API access needs that URL later, for the federated credential. First enable the OIDC issuer and workload identity, then capture the URL. Enabling workload identity also installs the `azure-workload-identity` mutating webhook, which you deploy manually only on non-AKS clusters.

```bash
az aks update \
  --resource-group <RESOURCE_GROUP> \
  --name <CLUSTER_NAME> \
  --enable-oidc-issuer \
  --enable-workload-identity

AKS_OIDC_ISSUER=$(az aks show \
  --resource-group <RESOURCE_GROUP> \
  --name <CLUSTER_NAME> \
  --query oidcIssuerProfile.issuerUrl -o tsv)
```